**Giving a Claude Code subagent memory that spans projects**

A subagent can keep what it learns and carry that knowledge into every project, as long as auto memory is on. On each run, Claude Code places up to the first 200 lines of the subagent's `MEMORY.md`, and no more than 25KB, into its system prompt. Memory limited to one project belongs in `.claude/agent-memory/`. For the cross-project kind, put `memory: user` in the subagent's frontmatter, and its knowledge is stored in `~/.claude/agent-memory/`.